Which Mythos version an app uses matters on Amazon Bedrock's `bedrock-runtime` endpoint if the app should stream a status line during reasoning. Claude Mythos 5.1 and Claude Mythos 5.2 are listed for it, whereas Claude Mythos Preview and Claude Mythos 5 are absent from that endpoint's list. In the Fable family, versions 5, 5.1 and 5.2 are all included. The list covers thinking titles, a Messages API beta turned on by setting `thinking.display` to `"titles"` and sending `thinking-display-titles-2026-12-01`.